Two siblings both maintain open-source code. One runs a hobby tool for labeling photos, and the other is a core maintainer of an encryption library. Over dinner they argue about whether being open source is enough to get free scanning from Anthropic's strongest models.

Being open source is only part of it. OSS Scanner, which Anthropic announced as available on Oct 8, 2026, is for eligible projects, and eligibility is decided case by case. The stated focus is projects with a critical impact on infrastructure and user security. The question for each sibling is therefore how much infrastructure and user security depend on the project, and neither can treat acceptance as automatic. For an eligible project, a core maintainer enrolls it through a pull request to the OSS Scanner repository on GitHub.